Deduplication of the `Tab Context` footer means that the Claude API prints a given tab state only when it is new. The footer is the tab summary that the API renders from an application's `browser_state` block in the browser use tool (`browser_toolset_20260801`). If later results carry a block describing identical tab state, that state is not rendered a second time. An executor can therefore fill in `browser_state` generously on successful results, at no cost.